**Calling Delete a Memory Store on Amazon Bedrock with curl**

Delete a Memory Store is the Claude API's beta endpoint on Amazon Bedrock for removing a memory store, and the deletion can't be undone. The curl command below calls it. It reads the region, the store ID and the AWS credentials from shell variables, and signs the request with AWS Signature Version 4.

```bash
curl https://bedrock.$AWS_REGION.amazonaws.com/anthropic/v1/memory_stores/$MEMORY_STORE_ID \
    -X DELETE \
    -H 'anthropic-version: 2026-10-21' \
    -H 'anthropic-beta: managed-agents-2026-04-01' \
    --aws-sigv4 "aws:amz:$AWS_REGION:bedrock" \
    --user "$AWS_ACCESS_KEY_ID:$AWS_SECRET_ACCESS_KEY" \
    -H "x-amz-security-token: $AWS_SESSION_TOKEN"
```